A person who wants to make a design or slide deck in Claude does not need a paid plan to have the feature, since availability starts at the Free plan. Pro, Max, Ultra, Team, and Enterprise plans include it as well. The feature is Claude Design, which has moved from its standalone site, claude.ai/design, into Claude; that site stays open until December 14, 2026.